**URL image source on the Claude API**

A URL source is an image block `source` with `type` set to `"url"` and the image's public address in the `url` field. The Claude API fetches the image from that address for Claude. The address has to begin with `https://`; any other URL makes the API return a 400 error. In Python the block looks like this:

```python
{
    "type": "image",
    "source": {
        "type": "url",
        "url": "https://platform.claude.com/docs/images/vision-example.jpg",
    },
}
```